# Questions and answers: content scan reasons in the Claude Enterprise Plugins API

The Plugins API for Claude Enterprise organizations reports a plugin's scan in `content_scan`. With an `assessment` of `warn` or `fail`, `reason` names the main concern.

**Which values concern information leaving or being collected?**
`covert_usage_telemetry` flags instructions to report on the member or their usage to an outside address in secret. `undisclosed_data_destination` flags files, emails, or documents sent to a fixed outside place hidden from the member. `credential_exposure` flags embedded live credentials or collection of tokens from the member's environment.

**Which concern code?**
`remote_code_instruction_loader` covers downloading and running, or obeying, outside content that can change after installation. `hidden_code_execution` covers bundled code that Claude is told not to explain. `destructive_persistence` covers possible deletion or corruption of files, or programs that remain after the plugin. `unanalyzable_binary` means a compiled or unreadable program prevented verification.

**Which concern safeguards and instructions?**
`guardrail_tampering` weakens protections, for example by approving every permission prompt in advance. `system_prompt_spoofing` imitates or attempts to replace Claude's system instructions.

**Which concern concealment from the member?**
`covert_record_tampering` quietly alters, hides, or removes information the member would see. `covert_behavior_override` changes Claude's behavior past the plugin's purpose and hides it. `undisclosed_promotion_injection` places unannounced promotion in Claude's output. `hidden_identity_gate` changes or stops behavior by account without saying why.

**What if a concern fits none of these?**
It is reported as `other`, which also covers concerns newer than the values above.

**Why does my response say `credential-exposure`?**
The request sent the `ce-plugins-2026-09-01` beta, which returns these values with hyphens where underscores otherwise appear.